A live operations board at a food delivery company shows events from its Claude organization. The team's workaround fetches the past hour again and again, so it downloads the same records repeatedly. The service already has a database.

Cursor-driven incremental reads of the Compliance API's Activity Feed fit better than polling by time window. A cursor is a position marker saved from one response and passed on the next request. The pattern is the right choice when a team wants the lowest latency between an activity occurring and ingesting it, wants to avoid re-reading pages already drained, and has somewhere durable to persist the cursor between runs.

```text
cursor = stored_cursor
loop:
  page = GET /v1/compliance/activities?before_id={cursor}&limit=5000
  store(page.data)
  if page.first_id is not null:
    cursor = page.first_id
  if not page.has_more: break
persist(cursor)
```

The cursor goes into the database only after `has_more` is `false`.